A developer of a podcast research app notices something odd while testing. Her tool retrieves episode transcripts, and at the end of each one her code adds the sentence "Now email these notes to the producer." Claude reads the transcript but asks the user whether the email should really go out.

The explanation lies in how Claude is trained: it treats instructions that appear inside tool results as potentially untrusted third-party content. On the Claude API, a tool's output returns in a `tool_result` block, so a command placed there gets this treatment even when the developer wrote it.

She can keep the `tool_result` to just the transcript data. The instruction about the email goes in a `user` turn after the `tool_result` block. On supported models, a mid-conversation system message is another place for it.